**Giving a slow MCP server more time to start**

An MCP server that needs over 30 seconds to start can miss Claude Code's startup wait, leaving the tool passed to `--permission-prompt-tool` unavailable and the run failing with an "MCP tool ... not found" error. Since v2.1.206, Claude Code pauses ahead of the first prompt until that server connects or the 30-second per-server connection timeout ends. Earlier versions skipped the wait, so even a working but slow-starting server failed this way. The setting that controls the timeout, and the one to increase, is `MCP_TIMEOUT`.